**Is there a schema my editor can use for `ant apply` YAML files?**

*I'm writing environment and memory store files for the Claude API and would like the YAML language server to know their shape.*

Yes. Add a comment at the top of the file that points the YAML language server at the schema for that kind. An environment file for `ant apply` (`ant` CLI 1.30.0 or later) starts like this:

```yaml
# yaml-language-server: $schema=https://platform.claude.com/schemas/ant/beta/environment.json
name: review-env
```

A memory store file uses `memory_store.json` under the same URL path:

```yaml
# yaml-language-server: $schema=https://platform.claude.com/schemas/ant/beta/memory_store.json
name: Review notes
```

Both schema URLs include the `beta` segment, so copy them exactly.